# Troubleshooting: an environment update is rejected

**Applies to:** the beta Update Environment method of the Claude API, `POST /v1/environments/{environment_id}`.

**First step.** Look at `error.details.error_code` in the response body. Four of this method's specific errors share HTTP status 400, so the status alone does not identify the cause. The method can also return the general HTTP errors that any Claude API method can return.

**`invalid_config_type_change` (400).** The request's `config.type` differs from the type stored for the environment. The `config` parameter accepts a `BetaCloudConfigParams`, a `BetaSelfHostedConfigParams` or null, which can suggest that an update could convert a cloud environment into a self-hosted one. It cannot, because an environment's type is fixed once the environment is created. Send a `config` whose type matches the stored one.

**`environment_archived` (400).** The target environment has been archived, and archived environments cannot be updated. The cause is the environment's state and not the fields in the body.

**`environment_update_disabled` (403).** Anthropic has turned off updating environments for the organization. This blocks changes only: the organization's existing environments still work as they are. It is the one code among the method's specific errors that comes with status 403.

**`claude_code_key_creator_not_member` (400)** and **`organization_on_hold` (400).** These two codes complete the method's list of five, and they arrive in the same `error.details.error_code` field as the others.